**The Claude Cookbook's workload-to-primitive table**

The Claude Cookbook notebook on context engineering (March 20, 2026) includes a table that maps workload characteristics to the context-management primitive worth trying first in the Claude API. It suggests the memory tool for sessions spanning days or weeks, tool-result clearing for large re-fetchable results, and compaction when dialogue is the primary context. The entries are hypotheses to test on your own agent, not answers, since every workload has quirks that a table can't capture.